**Q: First day with Claude Managed Agents. I have a session created in Python, but how do I say something to it?**

Send it an event. With the Anthropic Python SDK, call `client.beta.sessions.events.send`, passing the session's ID and a list of events. Your message is an event of type `user.message`, and its `content` is a list of blocks, here one `text` block. Managed Agents is in beta, so the call also takes `betas` with the value `managed-agents-2026-04-01`. In this example, `session` is the object returned by `client.beta.sessions.create`:

```python
import anthropic

BETAS = ["managed-agents-2026-04-01"]
client = anthropic.Anthropic()

client.beta.sessions.events.send(
    session.id,
    events=[
        {
            "type": "user.message",
            "content": [{"type": "text", "text": "What skills are available to you in this repo?"}],
        }
    ],
    betas=BETAS,
)
```